**Q: Does `*.googleapis.com` in a Claude Tag Google Cloud connection also match plain `googleapis.com`?**

No. In the allowed hosts of a Google Cloud connection made through Claude Tag's **Federated agent access**, a wildcard such as `*.googleapis.com` covers every subdomain but not `googleapis.com` itself. The breadth of the wildcard matters when a bundle holds several Google Cloud connections. Claude uses the first connection in a bundle whose hosts match a request, so an existing connection with `*.googleapis.com` under **Allowed hosts** already covers any subdomain you list for a new identity in that bundle. The **Connect a Google Cloud identity** dialog won't connect until that overlap is gone.